**YUVRawDataI420**

`YUVRawDataI420` is the frame object that the Zoom Video SDK passes into the `onRawDataFrameReceived` callback. It reports the frame size and exposes the Y, U and V planes, as shown in the Linux guide of the partner-built Zoom plugin in Anthropic's knowledge-work-plugins repository:

```cpp
int width = data->GetStreamWidth();
int height = data->GetStreamHeight();

char* yBuffer = data->GetYBuffer();
char* uBuffer = data->GetUBuffer();
char* vBuffer = data->GetVBuffer();
```

With these values in hand, the application converts the frame to RGB and draws it using Qt, GTK, SDL or OpenGL.